A head of marketing is tired of waiting a day or more for lawyers to clear each piece of copy, and asks whether anyone has shortened that wait.

Anthropic reported one case in its August 28, 2026 post "How Anthropic employees use Claude Tag." Molly Villagra, a product counsel on Anthropic's legal team, created a dedicated Slack channel where Claude Tag examines every marketing asset first. Claude Tag brings Claude into chat tools like Slack, where it picks up a thread's context, completes the task and posts results back. According to the post, the channel compressed marketing legal review turnaround from a day (or longer) to 30 minutes per asset.

The head of marketing should not plan around that figure as a promise. The post notes that its turnaround times reflect individual employees' experiences with specific tasks, and that results vary with the task, the tools connected and how Claude Tag is set up.